**When Claude Code CLI and IDE ignore the organization's default model**

A Claude Enterprise organization can choose a default model in Organization settings > Models and still see Claude Code CLI and IDE sessions start on a different one. One cause is a managed configuration file on the device that names its own starting model, which wins over the organization's choice. Look for a `model` setting in `managed-settings.json`: if it is set, the CLI and IDE start on that model and disregard the default from Organization settings.